**Handoff note for the next owner of our Claude API account**

We are on the Start tier, whose monthly spend cap is $500 USD. I keep a lower limit of our own underneath it to control costs, and you will inherit that setting.

*Changing it.* In the Claude Console, go to Spend limits (`platform.claude.com/spending/spend-limits`), find the organization's **Monthly spend limit**, click **Adjust limit** or **Set limit**, and enter a value. It can never exceed the cap of the tier we are on.

*Recognizing it.* When usage reaches a limit that we chose, calls fail with HTTP 400 and error type `invalid_request_error`. Read the first words of the message before debugging the request body:

- `You have reached your specified API usage limits` points to the limit we set.
- `You have reached your specified workspace API usage limits` points to a workspace limit.

*Clearing it.* The same message states when access resumes. Waiting is one choice. Raising the limit, or removing it, restores access earlier.

*The exception.* Our developers use Claude Code, and the Claude Code workspace has its limits checked separately. Claude Code requests that go over that workspace's limit can receive a 429 carrying a `retry-after` header rather than the 400.

*What it is not.* Ordinary rate limiting on the Messages API is a different matter. Passing a model class's requests, input tokens or output tokens per minute returns a 429 that describes the exceeded limit, and the client waits out the seconds in `retry-after` when the header is there. Reaching the tier's own $500 cap also returns a 429, with no `retry-after` header; usage then pauses until 00:00 UTC on the first day of the next month unless a higher limit is requested sooner.